No direct measurement shows how a prompt's quality shifts when the effort setting of a Claude app changes. That gap matters in a cost-reduction search, where the best prompt is chosen at one effort point and the final configuration may sit at a lower one. Wording that worked with plenty of thinking behind it could weaken with less. The safeguard is to test model, prompt and effort together at the end, in the effort re-sample known as the joint confirm.